Each month, the developer of a furniture-assembly chatbot exports application logs, tags every Claude call as US or anywhere, and multiplies token counts in a spreadsheet to see what each group cost. The routine is slow and misses calls made by other teams.

Claude Platform's Usage and Cost Analytics API can replace the spreadsheet, because it tracks usage and costs by inference geo. Inference geo is the data residency setting for where model inference runs, set through the `inference_geo` parameter or a workspace default, with the values `"us"` and `"global"`.

The split matters because the two values are priced differently. On Claude 4.6 and later models, `inference_geo: "us"` costs 1.1x the standard rate for input tokens, output tokens, cache writes and cache reads, while `"global"` uses standard pricing. Viewing costs by inference geo shows how much spending comes from US-only traffic.